**We shipped a `fail` version with scanning off. Could that come back to bite us?** *Content scanning is definitely off for us, so we went ahead with a plugin version through the Claude Plugins API even though its scan failed.*

It could. While content scanning is off, a scan normally blocks nothing and you can go on with the version. The result stays stored, though, and it counts from the moment someone turns scanning on. A `fail` that has no effect today could block the version then.

Your code won't be able to read the setting either: no field of the Plugins API shows whether content scanning is on. Unless you know it is off, assume it is on and treat any result other than `pass` or `warn` as blocking the version.